**Practice problems: Claude Managed Agents costs on Claude Opus 5.6**

Each problem uses Anthropic's rates for Claude Opus 5.6 ($4 per million input tokens, $20 per million output tokens) and the Claude Managed Agents runtime rate of $0.08 USD per session-hour in the `running` status.

**Problem 1.** A coding session runs for one hour, reading 50,000 input tokens and writing 15,000 output tokens. What does it cost?

*Answer.* Input is 50,000 × $4 / 1,000,000 = $0.20. Output is 15,000 × $20 / 1,000,000 = $0.30. Runtime is $0.08. The total is **$0.58**.

**Problem 2.** Prompt caching is now active, and 40,000 of those input tokens are cache reads. What is the new total?

*Answer.* The 10,000 uncached tokens cost $0.04. Cache reads cost 40,000 × $4 × 0.05 / 1,000,000 = $0.008. With $0.30 of output and $0.08 of runtime, the total falls to **$0.428**. The 0.05 multiplier belongs to Claude Opus 5.6; look up the cache read price again before repeating this for another model.

**Problem 3.** During the session in Problem 1, the agent triggers 20 successful web searches, and the token counts already include their results. What changes?

*Answer.* Web search inside a session costs the standard $10 per 1,000 searches, so 20 searches add $0.20, giving **$0.78**.

**Problem 4.** Return to Problem 1, with the agent's `model.inference_geo` pinned to `"us"`. What is the total?

*Answer.* Pinning inference to the US bills the session's tokens at 1.1x, the same data residency multiplier that US-only inference carries on the Messages API. Tokens become $0.50 × 1.1 = $0.55, and runtime brings the total to **$0.63**.